Before launch, the developer of a fan-fiction archive drafts a prompt that checks many reader reviews in a single Claude API call to `claude-haiku-4-5-20251001`. Three worries remain: a review in the middle could be passed over, only some of the applicable violations could be reported, and formatting around the JSON could break the Python parser.

The batch moderation prompt in Anthropic's content moderation guide closes with a note for each worry, placed after the messages, the unsafe categories and the JSON format:

```text
Important Notes:
- Remember to analyze every message for a violation.
- Select any number of violations that reasonably apply.
- Do not include markdown formatting or code fences in your response.
```

The first asks for every review to be examined. The second leaves the number of violations open. The third matters because the reply text goes straight to `json.loads`.